A whole multistep operation, such as clicking a field, typing and clicking again, can finish inside one turn when Claude controls a desktop through `computer_toolset_20260801`. That happens because a single Claude API response may contain several `tool_use` blocks, known as a batch action. Applications that ask a person to approve consequential actions, such as completing a financial transaction or agreeing to terms of service, should therefore run the human confirmation check ahead of every individual block.